"AI capabilities and limitations" on Claude Academy ends with a diagnostic for any unexpected AI output. First, name which property is in play: Next Token Prediction, Knowledge, Working Memory or Steerability. Second, place the task on that property's spectrum from capability to limitation. Third, apply a targeted fix instead of a generic retry. The course also links the four properties to the 4D Framework (Delegation, Description, Discernment, Diligence) and has learners practice calibrated trust by locating tasks on each continuum.